**Q: Two test cases I'm writing for our Claude chat persona: a user asks about a rival insurer's plans, and a marathon chat where the tone might slip. Which guardrails apply?**

Each case has its own guardrail for Claude support chatbots. The rival question calls for a competitor mention filter, which maintains brand focus by keeping any competitor's products or services out of the responses.

The marathon chat calls for increasing output consistency. The aim of that guardrail is to prevent Claude from changing style or going out of character, even during long, complex interactions. If your assistant has a persona, like Eva of Acme Insurance Company in Anthropic's sample chatbot, check that late replies keep the same character and style as the opening greeting.